A news summarizer on Azure is supposed to be recognized by its client ID. The developer wrote an access rule matching `azp`, triple-checked the ID, and still gets denied on every attempt to obtain Claude credentials. Decoding the token shows `ver` is `1.0`.

The rule is an Anthropic federation rule, the part of Workload Identity Federation that matches a token's claims before issuing an Anthropic access token. In a Microsoft Entra v1.0 token, the calling identity's client ID appears in `appid`, not `azp`. The two claims never appear together in one token, so a rule matching on `azp` can never pass against a v1.0 token, however correct the value is.

The fix is to put the client ID under `appid` in the rule's `claims` map in place of `azp`.